**Can I run several Claude Code cloud tasks at once, or is it one at a time? I'm assuming two tasks on the same repo isn't allowed.**

Parallel tasks are supported, and your assumption about the shared repository is mistaken. In Claude Code cloud sessions, which run on cloud infrastructure, every task gets an isolated environment of its own. That lets Claude work on several different issues, or several different repositories, simultaneously. Each task advances independently of the others and ends with its own pull request. Two or more tasks may also target the same GitHub repository at the same time, so you could, for instance, assign separate bugs in one project to separate tasks.